**A new channel message from Claude that points to an earlier thread**

Members of a Slack channel may see Claude start a fresh top-level message containing someone's prompt and a link to an older thread, with Claude's work following in the replies beneath it. That message is the head of a forked thread. It appears because a person in the older thread, which was in a public channel, asked Claude to continue the conversation elsewhere, in the same channel or a named one. The Claude Tag command that produces this message is `!fork`.